The "⚠️ ASSIGNMENT GAP" template in the `ip-clause-review` skill (Anthropic's claude-for-legal, `ip-legal` plugin) has four parts. It names the contract section and the specific issue. It states the risk: such a gap surfaces in M&A diligence years later, and the counterparty or a successor may have residual rights in work product the company thought it owned. It gives a proposed redline. It ends with escalation to the approver set in the practice profile:

```markdown
**Escalation:** Per `~/.claude/plugins/config/claude-for-legal/ip-legal/CLAUDE.md`, assignment-scope gaps escalate to [approver].
```